**Q: How many Haiku and Sonnet options do I have for a tagger that needs JSON matching a schema?**

Six in total. The Claude Platform feature for this job is structured outputs, where the request includes a JSON schema and Claude's response follows it. Two Claude Haiku models and four Claude Sonnet models support it.

| Family | Supported model IDs |
|---|---|
| Claude Haiku | `claude-haiku-5-5`, `claude-haiku-4-5-20251001` |
| Claude Sonnet | `claude-sonnet-4-6`, `claude-sonnet-5`, `claude-sonnet-5-5`, `claude-sonnet-5-6` |

The Haiku 4.5 entry is listed with a dated ID, `claude-haiku-4-5-20251001`, while the other five IDs have no date suffix. In the Python SDK, the chosen ID goes in the `model` argument of `client.messages.parse()`.